Plugin installs in Claude Code, Anthropic's agentic coding tool, became stricter about npm sources in version 2.1.286. An npm source that is a git repository or a folder is refused at install time. The same release also limited where a plugin's dependencies come from: Claude Code installs them only from registry packages.